**Q: I just logged in to Claude Code with a different account and got "Sign in again to take your previous account or API key off the config file." The login seemed to work, so what is it complaining about?**

That warning appears after you sign in to Claude Code. It means any account you were signed in with earlier may still be stored in `~/.claude.json`. If a Claude Console login created an API key on Linux or Windows, that key may still be in the file too.

To fix it, sign in once more from your shell:

```bash
claude auth login
```

For a Console account, add the flag:

```bash
claude auth login --console
```